Litera's document comparison in Claude follows a short sequence. The user uploads two or more versions of a document and asks Claude to compare them. What comes back is a redline, a marked-up view of the changes, together with a link for reviewing it in the Litera viewer. One licensing condition applies: comparisons require a Practice of Law Pro or Advanced license.